`purview_sensitivity_labels` on the Claude Compliance API's `claude_file_uploaded` activity takes its values from unsigned text inside the uploaded file. For that reason the Microsoft Purview labels it reports are a signal to alert on, and they are not proof of how the file is classified. The values are also not encrypted with the organization's customer-managed key, if the organization has one.